**Decision guide: does the Alpic listing fit the job?**

Three questions show whether Alpic, a listing in the Claude marketplace, matches what a developer needs.

**1. Where is the server or app hosted?**
Alpic's listing is for managing MCP Servers and MCP Apps (MCP is the Model Context Protocol) that are hosted on Alpic, the service at Alpic.ai. A developer who hosts an MCP server or an MCP App with Alpic.ai is within its stated scope, whichever of the two it is. The listing makes no claim about servers or apps hosted anywhere else.

**2. Is the task one that the listing names?**
Its description reads: "Manage your projects, debug deployments, and check analytics for any MCP server and MCP App you host with Alpic.ai". Project management, deployment debugging and analytics are therefore the three stated uses.

**3. Does a tool name match the task?**
The Alpic listing provides five tools. It states their names without further description, so the grouping below follows the wording of the names.

| Subject in the tool name | Tool or tools |
|---|---|
| Projects | `list-projects` |
| Teams | `list-teams` |
| Deployments | `deployment-logs` |
| Analytics | `get-analytics`, `show-analytics` |

A developer who hosts with Alpic.ai and whose task is among the three stated uses can follow the "Add to Claude" link on the Alpic listing page, which opens in a new tab.